Backstage at a community theater, two agents maintain the same prop notes, and the developer has started sketching rules for whose version should survive a clash. On Claude Managed Agents (beta) those rules already exist. In a self-hosted sandbox, the worker that syncs a memory store attached with `access: "read_write"` resolves conflicts at its next sync. A conflict is a memory changed on both sides since the previous sync.

| Store | Sandbox | Outcome |
| --- | --- | --- |
| Changed | Changed | The store's version overwrites the file. |
| Changed | Deleted | The store's version is written back to the sandbox. |
| Deleted | Changed | The memory is recreated from the file. |

A changed store version therefore always prevails, and the sandbox file prevails only over a deletion in the store. In the first two cases the agent's work is lost, and only a warning in the worker's log shows it.